**Q: With the S&P Global funding-digest skill, I've been assuming any company that resolves in `get_info_from_identifiers` is fine to run a funding query on. Is that safe?**

No, resolving is not enough. According to the skill's Sector Seed Companies Reference in anthropics/financial-services, seed companies marked as subsidiaries or acquired will still resolve in `get_info_from_identifiers`, with the status "Operating Subsidiary", but they return zero funding rounds. The skill skips these companies for funding queries. Shockwave Medical is one such case: the reference notes that Johnson & Johnson acquired it in May 2024 and that it is now a subsidiary with no independent funding rounds.